A Slack channel that has been set up for Claude Tag, the feature where Claude answers Slack mentions, has two identifiers. One is Slack's own, such as `C05HJKL6MNP`, found in `slack.channel_id`. The other is assigned at setup and looks like `slch_011CZkZmRt4vNq8sHbYw2KdX`. To change the channel's settings afterward, a Claude Enterprise developer sends the second one, which is the channel object's `id` in the beta Claude Tag API.